A background job can finish on the application's side while the Messages API still regards its tool call as running. The state changes only when the final result, a `tool_result` block without `status: "running"`, has been added to `messages`. The state began with the application's first answer to the call, in the `user` message right after it, which did carry `status: "running"`. A call that starts this way is an async call, the term used in async tools for Claude Opus 4.8 and newer models.